**Q: We look after several Zoom sub accounts, and I've been asked to automate setting up and controlling their Zoom Rooms. Which classic scope is meant for that, and what does it reach?**

Look at `room:master`, the classic OAuth scope described as "View and manage sub account's Zoom Rooms information". For the rooms themselves it lists Add a Zoom Room, List Zoom Rooms and Delete a Zoom Room. For configuration it lists Get and Update Zoom Room settings, plus Get and Update Zoom Room account settings. Its operational APIs include Use Zoom Room controls, Change Zoom Rooms app version, Config Zoom Room Controller Apps and Get Zoom Rooms virtual controller URL. The full list is in the Zoom plugin's `oauth` skill, in the anthropics/knowledge-work-plugins repository.